**Q: What's ai-tool-handoff for?**

It is a skill in the corporate-legal plugin of Anthropic's claude-for-legal GitHub repository, and it has three jobs. It detects when Luminance, Kira or a similar bulk-review tool is in use. It hands the high-volume clause extraction off to that tool. Then it quality-checks (QAs) the results that come back.

How closely those results get checked depends on a trust level recorded in the plugin's practice profile, `~/.claude/plugins/config/claude-for-legal/corporate-legal/CLAUDE.md`. The possible levels are use as-is, spot-check and full re-review. The skill manages the handoff and the QA only. A human, or the tool's own interface, runs the extraction itself.